Lucas wrote a small scheduled job that saves a fresh token to a file for his company's Google connection. Requests work for a while, then fail. Earlier in the log sits a warning containing `upstream <name>: Google issued an access token that expires in <N>s`.

The warning comes from Claude apps gateway, on an upstream (a provider the gateway sends model requests to) whose Google credentials file has type `external_account`. In that file, `credential_source` points to a token. Requests succeed until the access token Google issued expires. After that they fail, unless the token that `credential_source` points to was renewed first.

Because a process writes that token to a file in Lucas's setup, the fix is in his job's schedule. It needs to write a new token more than five minutes before the old one expires.